**The `data` field in a Bedrock thread events response**

`data` is the response field that holds a thread's events in List Session Thread Events, the beta Claude Managed Agents endpoint on Amazon Bedrock (`GET /anthropic/v1/sessions/{session_id}/threads/{thread_id}/events`). It is an array whose items have the type `BetaManagedAgentsBedrockSessionEvent`. The array is ordered by `processed_at`, a timestamp field that looks like `2026-03-15T10:00:00Z` on an event.